After a rebrand, Mei-Ling has an old pitch deck and a newer Confluence page that disagree about how the company describes itself. If a tool searches everything on its own, she wants to know where its findings came from and whether it noticed the disagreement.

Tribe AI lists this among the key design decisions for Brand Voice, its plugin for Claude Cowork. The README describes the discovery agent, the component that searches platforms for brand materials, as "autonomous but accountable." It is designed to show its work with provenance, meaning where material came from, and with conflicts.

The agent is defined in `agents/discover-brand.md`. Mei-Ling starts discovery with:

```
/brand-voice:discover-brand
```

Conflicting documents that the plugin cannot resolve are surfaced as open questions for team discussion, each with an agent recommendation.